**How to add lower-cost workers to a catalog-cleanup job on Claude Platform**

A retailer has many thousands of product listings to normalize, and the job currently sends every listing to Claude Opus 5.6 (`claude-opus-5-6`). The job can use two models. A multimodel strategy teams a frontier model with a cheaper Claude model, and the result is that the cheaper rate covers the majority of tokens.

1. **Find the bulk work.** Rewriting each listing to a house format is repetitive and accounts for most of the volume. Deciding how to divide the catalog is a much smaller task.
2. **Pick the pattern.** Large amounts of routine work suit the orchestrator pattern, one of the two common multimodel designs. An orchestrator is the model that directs the job, and workers are the lower-cost models to which it delegates the bulk of the work.
3. **Choose a worker model.** Claude Haiku 5.5 is the suggested starting point when the lowest latency and price matter, and its example use cases include subagent tasks and high-volume intelligent processing.
4. **Read what changed.** Claude Haiku 5.5 is the newest Haiku model, and it arrives with breaking changes, new features and behavior differences. Review all three before pointing existing Haiku code or prompts at it.
5. **Test on real listings.** Build benchmark tests for the catalog, run them with the actual prompts and data, and compare accuracy, response quality and edge-case handling.
6. **Weigh the tradeoff.** Compare the measured performance of the two-model design with its cost before replacing the single-model job.